**`tools/list --app-info` in the MCP Inspector CLI**

`--method tools/list --app-info` probes every tool on a server, over a single connection, for an MCP App UI. Its output is always NDJSON, one JSON line per tool, regardless of `--format`. The `--format json` option reshapes only the single-tool output of `tools/call --app-info`. In the MCP Inspector CLI command below, `<server>` is the server target and `jq` keeps the tools whose `hasApp` field is true.

```bash
mcp-inspector --cli <server> --method tools/list --app-info | jq -c 'select(.hasApp)'
```